A furniture retailer's chat assistant has a `create_order` tool that takes nested line items, a delivery date and an optional gift note. The developer has been pasting sample calls into the system prompt to convey the intended date format and nesting.

On the Claude API, sample calls have their own place, the `input_examples` field of a tool definition. These tool use examples show Claude how to call the tool: when to include optional parameters, which formats to use, and how to structure nested inputs. One order with a gift note and one without would illustrate the optional field.

`input_examples` is a plain field on the normal `tools` entry, so it needs no beta header and no beta namespace. A Python request through the ordinary `client.messages.create(...)` can carry it.

```json
"input_examples": [
  {"items": [{"sku": "CH-12", "qty": 2}], "date": "2026-11-03", "gift_note": "Enjoy!"},
  {"items": [{"sku": "TB-4", "qty": 1}], "date": "2026-11-10"}
]
```